A research tool for journalists has a side panel meant to show short notes on what the Claude agent is doing as it works through archives. The developer needs a dependable way to tell which parts of each response belong in that panel.

Progress updates on the Claude API serve this purpose. Set the `display` field of the `thinking` parameter to `"updates"` and send the beta header `thinking-display-updates-2026-08-18`. With that setting, any `thinking` block that contains text is a progress update, so a non-empty check is enough to identify one. With the Python SDK:

```python
response = client.beta.messages.create(
    model="claude-opus-5-6",
    max_tokens=16000,
    betas=["thinking-display-updates-2026-08-18"],
    messages=[{"role": "user", "content": "Outline how to fact-check a quote."}],
    thinking={"type": "adaptive", "display": "updates"},
)
for block in response.content:
    if block.type == "thinking" and block.thinking:
        print(f"[update] {block.thinking}")
```

The feature is in beta, which is why the call goes through `client.beta.messages.create`.